**When to leave "Bearer" out of the key you give Claude**

Whether to type `Bearer ` before a key depends on where you enter it while adding a custom connector to Claude. A value under **Request headers** goes out unchanged and needs the scheme typed in. The bare key is correct when Claude supplies the scheme, which happens in versions of the **Add custom connector** dialog that show **Send as**, after you choose **Authorization: Bearer**.